**Archived vaults and credentials from before Managed Agents 0.20.0**

Vaults and credentials that you archived before release 0.20.0 of self-hosted Claude Managed Agents may still hold secrets. Those secrets can stay in your database or secret manager unless you delete the archived items. The timing is flexible: unlike most upgrade changes, which come before the maintenance window, this deletion can be done either before or after the upgrade.